Ramp CTO Rahul Sengottuvelu told Boris Cherny, the creator of Claude Code at Anthropic, that there are two ways to look at AI models: as a current snapshot, or as something with a rate of change. Watching the rate of change, he said, lets you "begin to see the pattern of rising intelligence and agency." By agency he meant the ability for models to do more things. He added that "paying attention to the scaling itself has been very helpful for us," referring to Ramp.